Fourteen days is the interval after which old Claude memory may be deleted once it has been transferred to a new memory system. Memory that is already beyond the data retention period can be removed earlier. The transfer happens after a move to the new unified Claude experience, the Enterprise plan feature that brings chat and Cowork together and is labeled Chat and Cowork unified in admin settings.